**After uploading notes.txt to Anthropic's Files API, do I point my cited `document` block at the filename or a path or what?**

Neither. Use the `id` value that the upload returned, and pass it as `file_id` inside a `source` whose `type` is `"file"`. In Python, the block for a Claude API request with citations looks like this:

```python
{
    "type": "document",
    "source": {"type": "file", "file_id": file_id},
    "title": "Document Title",
    "citations": {"enabled": True},
}
```

Here the variable `file_id` holds that returned `id`. If you later upload a PDF, the reference is written identically, because plain text files and PDFs stored through the Files API share this one `source` shape. What differs is the result: plain text is cited by character index, and a PDF by page number.